The `name` of a custom tool in Claude Managed Agents, a tool that your application executes, has three restrictions. It can't begin with `mcp__`, it can't begin with `ant__`, and it can't be identical to the name of a built-in agent tool such as `bash`, `read` or `web_search`. Breaking any of these rules produces a 400 error. A name like `get_weather` satisfies all three.